`ANTHROPIC_API_KEY` takes priority over `ANTHROPIC_AUTH_TOKEN` for both the Claude SDK and the `ant` CLI: as long as the key variable is set, they use the key and not the token. An admin session therefore unsets the key first. Once the key is gone and the token is exported, the SDK and the CLI send the token on every call in that shell, regardless of which profile (stored `ant` sign-in) is active.

```bash
unset ANTHROPIC_API_KEY
export ANTHROPIC_AUTH_TOKEN=$(ant auth print-credentials \
  --profile admin --access-token)
```